**Q: I've sat through plenty of theory-only AI talks. Anthropic's Netflix agent webinar is supposed to show actual implementations, right?**

Yes, that is how Anthropic describes it. Anthropic's description of "Scaling AI Agent Development at Netflix: Production Insights with Claude Sonnet 4.5" calls it a technical session that "goes beyond theory to show real implementations, architectural decisions, and demonstrated productivity improvements powered by Claude Sonnet 4.5." So it promises three things from Netflix's engineering organization: implementations that are real, the architectural decisions Netflix made, and productivity gains that Anthropic calls demonstrated. Claude Sonnet 4.5 is the model credited with powering them. The webinar is available on demand on claude.com.